A developer who inspects tracing data from an async tools session and looks for an entry representing a script won't find one. That absence is expected in Claude Managed Agents (beta header `managed-agents-2026-04-01`) and doesn't mean tracing is broken. Scripts simply aren't given a span, even though the OpenTelemetry spans feature does work in sessions that have async tools.